**Interview questions: distributed tracing for PHP services that call Claude**

These prompts suit a candidate who has used OpenTelemetry with the Anthropic PHP SDK. A span is a named, timed operation, and spans nest to form a trace.

**"Describe the nesting you expect when your code calls the SDK from inside an active span."**
A strong answer names three layers in order. The application's span is outermost, the SDK span is its child, and the Claude API span sits beneath the SDK span. The candidate should add the condition: the application span has to be active at the moment of the call.

**"Can a beta sessions call be wrapped too? Sketch one."**
It can. Expect something close to this, running while a span such as `summarize_issues` is active, with `$session` being an existing session:

```php
$client->beta->sessions->events->send(
    $session->id,
    events: [
        [
            'type' => 'user.message',
            'content' => [['type' => 'text', 'text' => 'Summarize the open issues']],
        ],
    ],
);
```

Check that the event type is `user.message` and that its content is an array containing a `text` block.

**"A legacy module sends requests to the Claude API over raw HTTP. How do its API spans join your trace?"**
Without the Anthropic SDK in the path, the module itself puts the active span's trace context into the request headers. The same answer applies to any other client that stands in for the SDK:

```php
use OpenTelemetry\API\Trace\Propagation\TraceContextPropagator;

TraceContextPropagator::getInstance()->inject($headers);
```

A good follow-up is to ask whose context gets injected. The answer is the span that is active when the line runs.